**Which key works for listing plugins?**

The Claude API's List Plugins endpoint, `GET /v1/organizations/plugins`, accepts two kinds of credential:

- An Admin API key that has either the `read:plugins` scope or the `read:org_audit` scope.
- A Compliance Access Key that has the `read:compliance_org_data` scope.

The second option comes with a condition: `read:compliance_org_data` is accepted only while the Compliance API is enabled. When it isn't enabled, use an Admin API key with one of the two scopes above.

Whichever key you pick, the organization has to be on Claude Enterprise. The Plugins API isn't offered to Claude Platform (Claude Console) organizations or to organizations with HIPAA readiness enabled.